Olivia's consultancy opens a separate area in its Anthropic organization for every client engagement. She follows a manual checklist each time and wants the Rust service that tracks engagements to create, look up and edit those areas itself.

Workspaces are the resource for this, and the Anthropic Rust SDK manages them in beta through `client.beta().organization().workspaces()`. A new one comes from `create(WorkspaceCreateParams)`, which sends `POST /v1/organizations/workspaces`. An existing one lives at `/v1/organizations/workspaces/{workspace_id}`, where `retrieve(WorkspaceRetrieveParams)` reads with GET and `update(WorkspaceUpdateParams)` writes with POST. These three methods all return `BetaWorkspace`. To see the organization's workspaces, `list(WorkspaceListParams)` calls `GET /v1/organizations/workspaces` and returns `Page<BetaWorkspace>`.

```rust
// params: WorkspaceCreateParams
// returns BetaWorkspace
client.beta().organization().workspaces().create(params).await
```